Having worked out which AWS role to accept, the developer of a vinyl-record cataloguing tool still has to say what that role becomes on Anthropic's side, in which workspace, and for how long.

Those settings belong to the federation rule in Workload Identity Federation, which lets an AWS workload exchange an STS-issued token for Claude API access. An example rule:

```json
{
  "name": "prod-inference",
  "issuer_id": "fdis_...",
  "match": {
    "subject_prefix": "arn:aws:iam::123456789012:role/inference-worker",
    "audience": "https://api.anthropic.com"
  },
  "target": { "type": "service_account", "service_account_id": "svac_..." },
  "workspace_id": "wrkspc_...",
  "oauth_scope": "workspace:developer",
  "token_lifetime_seconds": 600
}
```

`issuer_id` points to the registered federation issuer, whose ID begins with `fdis_`. `target` names the Anthropic service account, with an ID beginning `svac_`. `workspace_id` takes a `wrkspc_` ID. This example sets `oauth_scope` to `workspace:developer` and `token_lifetime_seconds` to 600. The same values work in the Claude Console wizard and the Admin API.